**Q: My Claude API agent loop feels slower on later turns, even when the new message is tiny. It calls a lot of file-reading tools and I never remove anything. Is that related?**

Very likely. Prefill is the step where the model processes the input context before generating a reply, and prefill latency scales with context length. An agent that lets tool results accumulate with no context management pays to process the full accumulated context on every turn, however small the newest message is.

For a sense of scale, the baseline agent in the Claude Cookbook's context engineering notebook (March 20, 2026) started at 1,058 tokens on turn 1 and reached 335,279 by turn 5, about 96.3% of it file-read results. Tool-result clearing drops old, re-fetchable results while keeping the record that each call happened.